An IT administrator at a publishing house, Tomasz, has an Admin API key for his Claude organization and plans to use it in a cleanup script that retires an unused bot identity. That credential is the wrong kind for this task.

The bot identity is a service account, meaning a named non-human identity within the organization. The Claude API retires it through Archive Service Account, one of the beta organization endpoints, at `POST /v1/organizations/service_accounts/{service_account_id}/archive`. This endpoint does not accept Admin API keys. It requires an OAuth access token, and that token must carry the `org:admin` scope.

Tomasz can get a suitable token by running `ant auth login --scope org:admin`, or through a workload identity federation rule. His script then sends the token in the `Authorization` header as a Bearer token in place of the Admin API key.